A monitor in a Claude Code plugin is a shell command that Claude Code launches in the background at session start and keeps running until the session ends. Whatever it prints reaches Claude as notifications. Adding a `when` field changes the start, so that the monitor begins the first time a named skill runs. This monitor tails an error log:

```json
[
  {
    "name": "error-log",
    "command": "tail -F ./logs/error.log",
    "description": "Application error log"
  }
]
```